**How do I stop Claude's Microsoft 365 connector from reaching one type of data, say SharePoint files, across our tenant?**

Revoke the relevant Microsoft Graph permissions, which requires Microsoft Entra admin access:

1. At entra.microsoft.com, select "Enterprise Applications."
2. Remove the application type filter next to the search box.
3. Search for and open "M365 MCP Server for Claude," then go to Permissions.
4. On the Admin consent tab, select the permission in the Microsoft Graph list and click the "…" button.
5. Choose "Revoke permission" and confirm with "Yes, revoke."

Watch for overlap, since removing a single permission doesn't always remove the access. SharePoint is a good example: Files.Read.All also covers files stored there. Granular permission revocation, under Restrict access in the Microsoft 365 connector security guide, lists which permissions to revoke.